**Writing onboarding notes for a seed bank's engineers**

A lead engineer at a seed bank is documenting how new hires should reach the cataloguing agent on its self-hosted Claude Managed Agents server. Some use the SDK, some the `ant` CLI and some cURL, and the notes must say which betas each person types.

Two betas matter. File requests need `self-hosted-files-2026-12-09`, for the Files API that is in preview on self-hosted servers. Session requests also involve the Managed Agents beta, `managed-agents-2026-04-01`.

| Client | What to send |
|---|---|
| SDK | Pass the files beta with each call. Session calls add the Managed Agents beta automatically. |
| `ant` CLI | Pass the files beta with `--beta`. On session commands, also pass `--beta managed-agents-2026-04-01`. |
| cURL | Add the files beta to the `anthropic-beta` header. |

The notes should also warn that the hosted service refuses the files beta.